# Four ways a server tool extends a model

In the Claude API, a server tool is one that executes on Anthropic's infrastructure, so the application contains no handler code for it. Six belong to this category: web search, web fetch, code execution, advisor, tool search and the MCP connector. Four of them each answer a distinct limitation.

The first limitation is time. A model's knowledge stops at a cutoff, and the web search tool finds information beyond that point, with cited sources. In the Python SDK, one entry in `tools` enables it:

```python
import anthropic

client = anthropic.Anthropic()
response = client.messages.create(
    model="claude-opus-5-6",
    max_tokens=4096,
    tools=[{"type": "web_search_20260209", "name": "web_search"}],
    messages=[{"role": "user", "content": "What is the latest on the Mars rover?"}],
)
print(response.content)
```

The cited results come back in that same response.

The second is depth. When the material to read is already identified, the web fetch tool retrieves the full content of the specified webpages and PDF documents.

The third is reasoning power. With the advisor tool, a faster model does the work as the executor and consults a higher-intelligence advisor model in the middle of generating its response.

The fourth is scale. The tool search tool makes thousands of tools workable, because Claude discovers tools and loads them on demand.

Server tool results are ordinarily visible without any execution handling. The exception is a server tool that Claude calls in the same group of parallel tool calls as one of the application's client tools.